A site reliability engineer has merged a permission fix for a broken webhook and a unit test of the new permission passes. She wants to close the incident. The deploy-rollout triage reference in Anthropic's On-Call Kit would hold it open a little longer. Its rule reads: "Verify the fix with the same tools that found the bug." The reason given is that "A different tool verifying is a different claim." A unit test shows that the grant exists, which is not the same as showing that notifications arrive. In the reference's fictional webhook incident, verification went "through the same door": a real deploy, triggered from the true entry point and observed end-to-end into the channel, and explicitly not a unit test of the grant. The engineer should trigger a real deploy and watch the message land.